Simone's university has a main brand, a separate look for its athletics department, a minimum contrast rule, and a ban on the phrase "world-class." The first brand command that Claude built from her documents passed her review, yet it lacks these finer points.

That is expected: in Claude Cowork, the first /on-brand skill is a starting draft. Once it passes her own brand review, Simone tells Claude to harden it. With the brand folder selected, she sends:

```
Edit the /on-brand skill with my feedback.
```

She then layers in her exception list, her sub-brand variations (athletics), her accessibility minimums, and the phrasing she never wants to see. This takes a few minutes of conversation, and the skill enforces her system from then on.